Claude for PowerPoint can target individual slides or elements, so an edit does not require regenerating the whole deck. To make use of this, users of the add-in should be specific about what they want changed. A prompt such as "Simplify the text on slide 3, it's too dense" names both the slide and the change.